Which comes first in the request body, the conversation or the resumption settings? On Claude Models on Google Cloud (Google managed), the answer matters once prompt caching and the Resumable Messages beta (header `resumption-2026-10-08`) are used together. The conversation leads: in all request bodies, `messages` is written ahead of `resumption`. Four SDKs, namely Python, Go, Java, and PHP, are handled another way. With those, the developer doesn't arrange fields and instead holds `max_tokens` at one value throughout the turn.